**Q: I build evals for a living, so I'm curious: how does Gradial decide which model gets a job?**

Gradial evaluates models continuously against real customer workloads and selects the best model for a task in the customer's context. Anthropic's case study of the marketing execution company describes one of the evaluation frameworks that the team built. It tested models against 25 real content execution tasks from enterprise campaign workflows, spanning easy, medium and hard difficulty levels. The tasks ranged from adding compliance disclosure components to creating full dynamic web pages and emails with multi-section layouts and table structures. This 25-task framework was one among several that Gradial built, not its only test.